Working out the ID of any Zoom Phone outbound calling operation takes a verb, a level name (Account, Site, User or CommonArea) and a fixed ending. Exception rule operations end in `OutboundCallingExceptionRule` and begin with lowercase `list` or `delete`, or capitalized `Add` or `Update`, as in `listSiteOutboundCallingExceptionRule` and `AddUserOutboundCallingExceptionRule`. For countries and regions, the ending changes with the verb: `Get` pairs with `OutboundCallingCountriesAndRegions` and `Update` pairs with `OutboundCallingCountriesOrRegions`, producing names such as `UpdateCommonAreaOutboundCallingCountriesOrRegions` in the Zoom Phone API.